**On-call runbook: a budgeted Managed Agents session has stopped working**

Use this runbook for Claude Managed Agents (beta) sessions created with a `budget`. The budget is a hard ceiling on list cost, which is the session's consumption priced at public list rates. Start from what the session reports.

**The session reports `requires_action`.** A thread has asked for something and is waiting. In a multiagent session, this does not rule out the cap. A pending ask takes precedence, so when one thread waits on `requires_action` and another is paused at `budget_reached`, the session level shows `requires_action`. Answer the ask. The answer is a settle event, meaning an event that finishes work already in progress, and the budget lets it through.

**One thread is paused and another is still busy.** This is expected. All threads share one cap, but each pauses separately as the cap is reached. A thread can sit at `budget_reached` while a sibling completes the request it already had in flight.

**A `user.message` comes back with a 400.** A session at or over its budget refuses events that start work, and the error names the settle events it accepts: `user.tool_confirmation`, `user.tool_result`, `user.custom_tool_result` and `user.interrupt`. Change or remove the budget to continue.

**The `stop_reason` is `budget_reached` and a budget change is rejected.** Check first that the new value is strictly above the consumed list cost. If it is, check whether the session's usage now includes a model with no list price. In that case the budget cannot measure spend, changes are refused, and removal is the way to resume. In Python:

```python
unbudgeted_session = client.beta.sessions.update(session.id, budget=None)
```

Removal is one-way. That session can never be given a budget again, so confirm before running it.